Two strings cover the lifecycle status of a Managed Agents deployment: it is either `"active"` or `"paused"`. Code that branches on where a deployment stands in its lifecycle therefore has those two cases to handle. In the beta Deployments API of the Claude API, the type that holds this value is named `BetaManagedAgentsDeploymentStatus`.

```text
"active"
"paused"
```